**Comparison: what the bad actor ranking does with four levels of data**

Claude for Manufacturing, a plugin in the GitHub repository anthropics/claude-plugins-official, offers skills for quoting make-to-order jobs, writing nonconformances and 8Ds, diagnosing breakdowns and reporting the morning numbers. Its README states that it is a reference implementation, provided AS IS without warranty, not actively maintained or monitored, and closed to contributions.

The plugin's breakdown-diagnosis skill includes the bad actor ranking, which orders assets by the downtime they cause. It needs maintenance history across the asset base, not for a single machine. What Claude is told to deliver depends on what is available.

| Data available | Instructed behavior |
|---|---|
| Live maintenance history for all assets | Produce the full ranking |
| Exported maintenance history | Produce the full ranking at the export's freshness, and state that freshness |
| Partial asset coverage | Rank what is covered, list what is not, and never imply that uncovered assets are clean |
| No maintenance history | Say that the ranking cannot be produced and what would be needed |

The third row is consistent with another rule of the skill: an asset without history is unreported, which differs from being a good actor. Such assets go on a separate, labelled list, per the plugin's shared `absent-is-not-zero.md` file, so that none sits at the bottom of the ranking implying reliability.

In the fourth case Claude is told not to fall back on the downtime log alone. Downtime events and maintenance history answer different questions, and the log describes stoppages rather than assets. According to the skill, a stoppage-only ranking leaves out every failure caught before it stopped the machine, which is exactly the group that a good PM (preventive maintenance) programme creates.